A supervising counsel opens a finished licensing review and sees an entire column flagged, although only one cell in it was found to have a bad quotation. He asks why a single error casts doubt on the rest.

The answer is in Step 4, the normalization pass, of the tabular-review skill (corporate-legal plugin, Anthropic's claude-for-legal repository). Claude spot-checks quotes by re-reading the original document at the cited `location` and comparing the stored `quote` character-for-character. A mismatch has three effects: the cell is downgraded to `needs_review`, meaning a human must make the call, `quote_mismatch` is noted, and the whole column is flagged for a wider spot-check. The reasoning comes from how the review runs, with one sub-agent per document. If one sub-agent composed a quote, others in the same run may have too.